`reply_mode`, a setting of the Anthropic Terraform provider's `anthropic_beta_claude_tag_slack_channel` resource, describes how Claude takes part in a Claude Tag Slack channel. It keeps its current value when the `settings` argument leaves it out. That sets it apart from `enabled`, `instructions`, `model`, `environment_id` and `guest_policy`, each of which Terraform clears when it is omitted.